After a planning call, several people at a nonprofit gained access to a project holding the call's notes. Amara, who handles their tools, wants to know how each person got there.

In the Claude Compliance API feed, `GET /v1/compliance/activities`, each `role_assignment_granted` activity can carry `basis`, the reason a role was granted automatically. Three example values concern projects that hold a meeting's Claude Meetings notes. "meeting_invitee" marks a person invited to the meeting. "meeting_owner" marks the member for whom the project was created. "meeting_sender" marks the member whose request or Auto-join setting created the project for someone else.

In Python, with `activities` as the fetched list:

```python
meeting = [a for a in activities
           if a.get("basis") in ("meeting_invitee", "meeting_owner", "meeting_sender")]
```

The filter misses automatic grants recorded before `basis` existed (September 2026), since those omit the field.